Scheduling posts for social media and answering the comments they receive are two jobs that a Claude plugin advertises in the Claude marketplace, grouped as social media scheduling and posting. They sit in a listing otherwise devoted to advertising analytics and marketing reporting, where any change requires the user's approval. The plugin offering them is Supermetrics Ads & Marketing Analytics.